**A progress bar that fills faster than expected**

A genealogy site shows members how much room remains as they add family letters to one AI session. The bar multiplies an old rule of thumb, 150k words per 200k tokens, by five and promises 750k words for a 1M-token context window.

Words per token depend on the tokenizer, the component that splits text into tokens. The rough figures for Claude models are:

- Current tokenizer, introduced with Claude Opus 4.7: 1M tokens holds about 555k words, or 2.5M Unicode characters.
- Models before it: 1M tokens holds about 750k words.
- A 200k-token span: roughly 150k words.

Scaling the last figure up by five reproduces the older 750k estimate, which overstates capacity on the current tokenizer by nearly 200k words. For a 1M-token window on that tokenizer, the bar should treat about 555k words as full.